An expired domain can be sniped within the hour, which is one reason to keep its renewal date on a calendar. Renewal terms are set per registrar and run for one year or several. Typically the holder gets 30 days of grace and roughly 30 more days of redemption at a high fee before the name drops. Both the warning and this timeline come from the portfolio skill of the ip-legal (IP Counsel) plugin in Anthropic's claude-for-legal repository.